**`"error": "invalid_grant"` is tested ahead of other refusals**

`"error": "invalid_grant"` in a refresh response means that the refresh token can't be used now. Anthropic's Python sample for Linked billing (Claude Platform OAuth, beta) looks for it before the branch that lifts the hold for ordinary refusals, so the hold, a stored flag blocking further sends, stays in place. The record is saved with a new reason and `RefreshOnHoldError` follows.

```python
if error_body(response).get("error") == "invalid_grant":
    save_tokens(connection_id, replace(held, hold_reason="invalid_grant"))
    raise hold_error(connection_id, "The refresh returned invalid_grant.")
if response.status_code != 200:
    save_tokens(connection_id, tokens)
    response.raise_for_status()
```